The spreadsheet that Claude built for Hannah, a corporate development manager, is nearly right. One peer company doesn't belong in the set, and she would like more analysis of the others. Her instinct is to treat the file as final and patch it herself cell by cell.

She doesn't have to. The file came from the comps analysis Skill, one of the Claude for Financial Services Skills, which are in research preview for Claude for Financial Services users granted access through a waitlist. After Claude generates output with one of these Skills, the user can review it and ask for adjustments or for additional analysis. Hannah replies:

```
Swap out the third peer for ABC Corp, and expand the write-up of the peer selection rationale.
```

Changing the first pass is normal: the Skill produces the draft and the judgment stays with her. If a number doesn't tie out, she points it out and asks Claude to revise.